When an item records no sales during a period in which it also had no stock, the gap reflects a stockout and should not be read as a measure of what customers wanted. Such periods are detected and reported before calculations begin. The rule comes from the inventory-planner skill in Anthropic's Small Business plugin, which refers to its file `velocity_and_reorder.md` for more on the subject.